# Decision guide: where to sign in to a remote MCP server for Claude Code

HTTP and SSE Model Context Protocol (MCP) servers that use OAuth 2.0 need a sign-in, and the right place for it depends on how Claude Code is running. Check first whether the server is one that needs pre-configured credentials, because some do, and those come before sign-in.

| Situation | Where to sign in |
|---|---|
| Working in an interactive session | Run `/mcp` |
| Working in a shell | Run `claude mcp login <name>` |
| About to start a `claude -p` or Agent SDK run | Sign in on the same machine before starting the run |
| Using one of the Anthropic-hosted connectors that connect on claude.ai | Connect it on claude.ai |
| A connector delivered to a cloud session needs authorizing again | Reconnect it at claude.ai/customize/connectors |

The cloud session row points to claude.ai because such a session uses the authorization you granted there.

**Machines without a browser.** During an SSH session, or on Linux without a display server, `claude mcp login` detects that no local browser is available and prints the authorization URL. Open it on your local machine, then paste the full redirect URL from the address bar back at the prompt. Pasting requires an interactive terminal, so connect with `ssh -t`.

**Machines with a browser you'd rather not launch.** The `--no-browser` flag forces the same URL prompt even when a local browser is detected:

```bash
claude mcp login sentry --no-browser
```